Claude can work inside PowerPoint itself, which is the option to know about when your deck is already a PowerPoint file. This differs from Claude Slides, where the deck opens beside a conversation with Claude and you edit, present and download it there. Claude Academy covers the PowerPoint route in a tutorial titled "Building a PowerPoint with Claude".